Shell scripts are dense with double quotes. A backup-script generator has Claude Opus 5.6 save them via `write_file`, and its developer assumed an `except ValueError` around the stream would catch every piece of broken JSON. One call still reached the tool with an argument missing.

Under `eager_input_streaming` the Claude API does not validate tool input, and the Python SDK parses it tolerantly. `ValueError` is raised only for JSON it cannot parse at all. Other malformed JSON, for example with an unescaped inner quote, can silently come back as a truncated or mistyped object. Check the types before calling the tool:

```python
args = block.input
valid = (isinstance(args, dict)
         and isinstance(args.get("path"), str)
         and isinstance(args.get("contents"), str))
```

Here `block` is a `tool_use` block from `stream.get_final_message()`. When `valid` is false, the tool stays uncalled.